**Analyst here, not a programmer. My Agent Skill is all reading and writing. Is there a worked example of a structured workflow with no scripts at all?**

There is, because the checklist pattern (a list of steps that Claude copies into its response and checks off) works for any complex, multistep process. Anthropic's research synthesis example has five steps and no code:

1. **Read all source documents:** review each document in the `sources/` directory, noting main arguments and supporting evidence.
2. **Identify key themes:** look for recurring themes and for places where sources agree or disagree.
3. **Cross-reference claims:** confirm that each major claim appears in the source material.
4. **Create structured summary:** organize by theme, giving the main claim, supporting evidence and any conflicting viewpoints.
5. **Verify citations:** check that every claim references the correct document, and return to Step 3 if citations are incomplete.